**Worked example: planning a Java SDK upgrade for a service that uses Agent Skills**

A Java service manages custom Agent Skills through `client.beta().skills()` on a Claude Java SDK release older than 2.59.0. Such a release adds the `skills-2025-10-02` header to those calls even with no beta names given, and its types describe the beta response shapes. The service depends on those types, so it holds its current release until the following changes are ready.

| Area | Before | After (Java SDK 2.59.0 or later) |
| --- | --- | --- |
| Namespace | `client.beta().skills()` | `client.skills()` |
| Stored version | `"1759178010641129"` | The version's `id`, such as `"skver_01AbCdEfGhIjKlMnOpQrStUv"`, or `latest` |
| Skill reference in beta Messages `container` | `BetaSkill` | `BetaContainerSkill` |

The namespace move has a counterpart in each language. Rust makes the same change as Java. C# and Go go from `client.Beta.Skills` to `client.Skills`, PHP from `$client->beta->skills` to `$client->skills`, and the general spelling is `client.beta.skills` to `client.skills`. Raw HTTP callers remove `anthropic-beta: skills-2025-10-02`.

For versions, a Messages request can name a version ID or `latest`, plus the catalog version when the Skill is one of Anthropic's.

The renamed reference type still holds `type`, `skill_id`, and `version`. `BetaSkill` continues to exist but now means the Skill resource, mirroring `Skill` and `ContainerSkill` outside beta.

Had the service kept `client.beta().skills()` after upgrading, it would receive the new shapes as `BetaSkill`, `BetaSkillVersion`, `BetaDeletedSkill`, and `BetaDeletedSkillVersion`. In PHP, the two version types are named `SkillVersion` and `DeletedSkillVersion`.